**What happens without an authenticated Gmail connection**

A lawyer who has not authenticated the Gmail MCP, the separately configured server integration for Gmail, still receives drafts of the weekly status emails to outside counsel. They arrive only as markdown files, and Claude notes the fallback in the summary of the run. Drafts inside Gmail are created solely when that integration is authenticated. The rule comes from oc-status, the status-request skill in the litigation-legal plugin of Anthropic's claude-for-legal GitHub repository.